Hana, a data engineer, lets Claude refactor her pipeline scripts without stopping for approval at each command. A colleague asks her which model decides that those commands are safe to run, and she assumes it is the one she chats with.

In Claude Code's auto mode, a classifier model reviews actions instead of the user, and by default those classifier requests go to Claude Sonnet 5. Some sessions use a different classifier model, for example one that runs on Claude Sonnet 4.6.

Hana should also run `/status` at the Claude Code prompt. If `Auto mode server` reads `Enabled`, the server reviews actions as part of the session's model requests. Claude Code then sends its own classifier requests only for calls that fall outside the server's review.